For streaming calls, the Anthropic SDK's `anthropic.messages.create` OpenTelemetry span lasts until your code either reads the entire stream or closes it. Code that quits reading early must therefore close the stream, or the span doesn't end. Any span that you start during the read loop becomes a sibling of the SDK span, not a child. Starting one span of your own around both the call and the read loop groups those spans with the request.